**PayPal, Venmo and Claude payments**

PayPal and Venmo are third-party payment processors, and Anthropic does not accept such processors for Claude purchases. The two are examples, so the exclusion covers third-party payment processors in general. A transaction attempted with an unsupported payment method will likely be declined. Anthropic accepts credit cards and debit cards for all purchases, along with ACH bank transfers for API accounts on monthly invoicing.